**I read our eval's harness and grader line by line, but the case set for our Claude app has hundreds of rows. Do I have to read all of them too?**

No, don't try to read every case inline. The harness and grader are code that you can read end to end, while a case set of hundreds of items is too large for that. Audit it in three tiers:

1. **Programmatic checks** over the full set, using a short script that loads every case.
2. **A close read of a stratified sample** of twenty to fifty cases.
3. **A per-case LLM auditor**, one isolated model call per case, for sets beyond a few hundred items.

The script supplies exhaustive coverage cheaply, and the sample gets the detailed per-case checks.